**`hooks/hooks.json` in Claude Code plugins**

`hooks/hooks.json` is the file in which a Claude Code plugin defines its hooks. Each event, such as PreToolUse, Stop or SessionStart, lists entries that have a `matcher` and a `hooks` array. Anthropic's hook-development skill says that in this file the events sit inside a required `hooks` wrapper, and that plugin hooks merge with the user's hooks and run in parallel.

```json
{
  "hooks": {
    "Stop": [
      {
        "matcher": "*",
        "hooks": [
          {
            "type": "prompt",
            "prompt": "Verify task completion"
          }
        ]
      }
    ]
  }
}
```